**A `Terminating` pod that shows no session ID**

Assume it's yours. That's the rule on self-hosted Claude Managed Agents on Kubernetes when a `Terminating` sandbox pod reveals no session after two attempts. The full check lists sandbox pods and nodes, then reads each `Terminating` pod's log, then retries only if the log search printed nothing:

```bash
kubectl -n cma get pods -l anthropic.com/role=sandbox -o wide
kubectl -n cma logs <pod> -c fetch | grep "assigned session"
kubectl -n cma logs <pod> -c fetch --previous | grep "assigned session"
```

The retry differs by one flag, `--previous`, placed after `fetch`.